**A pull request you didn't ask for, on a new branch**

After handing a bug fix or some other concrete change to a Claude Code project, you may find a pull request already open without having requested it. You can also get one by asking. The code sits on a fresh branch whose starting point is the default branch of the repository. This is the default behavior of a cloud thread, meaning a project task running as a cloud session, and it holds unless you give different directions. Projects are a public beta for Pro, Max, Ultra, Team, and Enterprise plans.